"required" is a label on fields inside object-valued or list-valued configuration keys of Claude Desktop on third-party (3P) deployments. The object or list entry that holds the field is not valid without it. What happens next depends on the key: Claude Desktop drops that entry alone, treats the key as unset, or applies a restrictive value in its place. As an example of the label, `clientId` is a required field of `bootstrapOidc`.